The vault credential in the Sentry autofix quickstart (`managed-agents/sentry-autofix`) is the entry in an Anthropic vault that holds the Sentry MCP server's access token and refresh token. Anthropic checks the access token before a Claude Managed Agents session connects. When the token has expired, Anthropic exchanges the refresh token at the token endpoint recorded in the credential. A new sign-in is needed from the user only if that refresh fails.